A veterinary scheduling company built its own trace collector years ago. Now that Claude drafts its appointment reminders through the Messages API, an engineer has written a script that reformats request logs for the collector, assuming that only big-name vendors can receive Claude data directly.

The script is unnecessary if the collector accepts the OpenTelemetry Protocol (OTLP). The Claude API and the Anthropic SDK both produce OpenTelemetry traces, and those traces can go to any OTLP-capable platform, whether or not Anthropic lists it as a partner. A trace records one request from end to end, and each step in it is a span.

The engineer has two routes. SDK tracing means installing the SDK and registering a tracer provider, with no special permission. API tracing means adding a destination in the Claude Console or with the Admin API, which requires Admin permission. Enabling both puts SDK and API spans in one trace.